**Agent, environment and session in Claude Managed Agents**

The Claude Managed Agents API is built on three resources. An *agent* is a reusable config that holds a model, a system prompt and tools. An *environment* is a container template that covers packages and networking. A *session* binds one agent to one environment, mounts any files the agent needs, and produces an event stream. The three have different lifetimes: agents and environments are set up once and reused across many sessions, whereas every session is a single self-contained run. In the Anthropic Python SDK they appear as `client.beta.agents`, `client.beta.environments` and `client.beta.sessions`.